**Q: Why did the Model Context Protocol project bother with a formal contributor ladder? Couldn't maintainers just promote good people when they notice them?**

SEP-2148, "MCP Contributor Ladder" (a Process SEP created 2026-01-15, status Final), rejects that approach because informal advancement creates inconsistency and opacity. A contributor ladder is a defined series of roles, from first-time contributor through Core Maintainer, each with advancement criteria. SEP-2148 gives four benefits of making it formal. It sets clear expectations for all parties. It supplies a common vocabulary for discussing advancement. It creates accountability in advancement decisions. It also enables self-nomination, which reduces gatekeeping. As a Final SEP, it is preserved as a historical record of the design as accepted, so later changes are not reflected in it.